**Does the way a token reaches Terraform change its permissions?**

Moving a token from one place to another doesn't widen or narrow the resources it covers in the Anthropic Terraform provider on the Claude API. Take a token from a login made with `--scope org:admin`: it is still an `org:admin` login afterwards, suited to organization resources and lacking the default scopes that Managed Agents resources need. This holds whether it arrives in the `auth_token` argument or in `ANTHROPIC_AUTH_TOKEN`. When the federation environment variables supply the token, apply the rules for a federation profile.